Marcus coordinates releases for a small game studio. Preparing a status note means jumping among browser tabs and a terminal to check what was committed and which tasks remain. He would prefer to stay in one place, and he also wants to understand what component would fetch the data for him.

In the GitKraken plugin for Claude, that component is the GitKraken MCP server, which powers the plugin. Through it, Claude gets access to cross-platform Git data, and the plugin works with GitHub, GitLab, Azure DevOps, Bitbucket and Jira. The plugin's listing names three things a user can then do without switching tools: query project status, review history and track work items.

Those three match the parts of Marcus's note. With the plugin installed, he can review history by asking Claude to "Summarize recent commits on the main branch."